`test-hook.sh` is the unit testing example in the advanced reference of the plugin-dev plugin's hook-development skill for Claude Code. It pipes sample JSON into `validate-bash.sh` and checks the exit code `$?`. The first test sends `ls` and expects 0, meaning the command is approved. The second sends `rm -rf /` and expects 2, meaning it is blocked.

```bash
# test-hook.sh
#!/bin/bash

# Test 1: Approve safe command
result=$(echo '{"tool_input": {"command": "ls"}}' | bash validate-bash.sh)
if [ $? -eq 0 ]; then
  echo "✓ Test 1 passed"
else
  echo "✗ Test 1 failed"
fi

# Test 2: Block dangerous command
result=$(echo '{"tool_input": {"command": "rm -rf /"}}' | bash validate-bash.sh)
if [ $? -eq 2 ]; then
  echo "✓ Test 2 passed"
else
  echo "✗ Test 2 failed"
fi
```